**With Claude's text editor tool, should `create` fail on an existing file? And how does text get added at the very top?**

For the Claude API tool `text_editor_20250728`, `create` creates or overwrites. It takes `path` and `file_text`, and your handler writes `file_text` to that file. If the file already exists, make a backup of it.

```json
{"command": "create", "path": "notes.txt", "file_text": "First draft\n"}
```

Adding lines is the job of `insert`, which takes `path`, `insert_line` and `insert_text`. The text goes after the line numbered `insert_line`, and the value 0 means the beginning of the file:

```json
{"command": "insert", "path": "notes.txt", "insert_line": 0, "insert_text": "Title\n"}
```

Your application performs both operations locally, after confirming that `path` lies within the project root.